Product manager Claire doubts her engineer's plan to have their project-tracking integration hand back an ID that the assistant must repeat on every later request. She asks whether any well-known product works this way before approving it.

The plan matches explicit state handles, the tool-design pattern in the Model Context Protocol (MCP) proposal SEP-2567 (Final, created 2026-03-11). A create tool returns an identifier and other tools accept it. The proposal calls this already the norm in widely deployed remote MCP servers that manage durable resources, and two of its examples are close to Claire's field:

| Official remote server | Create tool and returned ID | Tools that take the ID |
| - | - | - |
| Linear | `create_issue`, issue id | `get_issue`, `update_issue`, `create_comment` |
| Notion | `notion-create-pages`, page id | `notion-update-page`, `notion-move-pages` |

Her engineer can mirror that shape with one creation tool that returns an ID and operating tools that take it as an argument.